An actuary moves all day between tables of figures and long written documents, and she asks a colleague where an AI model could help a team like hers. Anthropic's guide "Claude for the financial industry" has an answer for insurers. It describes insurance work as a mix of structured data and unstructured documents, much of it in regulated filings.

Anthropic says Claude can improve accuracy across the books, from filing accuracy to effective tax rates and recon (reconciliation) error rates. The guide names three insurance use cases and calls its examples illustrative rather than exhaustive: actuarial workbook review, regulatory filing slides prep, and scenario and liability modeling. Her own spreadsheets fall under the first item and her projections under the third, which gives her two candidate tasks to propose when the firm tries Claude.